**Q: Two local session 404s in the Compliance API, same `error.type`. How do I distinguish them?**

By the message. `Local session not found.` and `Local sessions are not available.` both arrive as HTTP 404 with type `not_found_error`, so the `message` field is what separates them:

```json
{
  "error": {
    "type": "not_found_error",
    "message": "Local sessions are not available."
  }
}
```

This is an exception to the general rule of matching on status and type. The difference matters because the handling diverges. The first concerns one session ID, which you remove from your queue if the session list no longer shows it. The second means the endpoints are unavailable to your parent organization, which can be temporary, so you keep your IDs.